**How to prepare for the quiz on features of Claude**

The "Quiz on features of Claude" belongs to the Claude Academy course "Building with the Claude API". It takes 5 minutes, is the fifth of the course's eight quizzes, and ends the "Features of Claude" module.

1. **Refresh the basics if you skipped ahead.** The opening module, "Accessing Claude with the API", shows how to get an API key and make a request. It also has lessons on multi-turn conversations, system prompts, temperature, response streaming and structured data.
2. **Review the first four lessons of "Features of Claude".** These are "Extended thinking", "Image support", "PDF support" and "Citations".
3. **Allow time for prompt caching.** The module returns to it across three consecutive lessons: an introduction, a lesson on the rules of prompt caching, and a lesson showing prompt caching in action.
4. **Finish with "Code execution and the Files API".** This lesson sits directly before the quiz.
5. **Take the quiz, then move on.** The next lesson is "Introducing MCP", which opens the module on the Model Context Protocol.

Three of the eight quizzes remain after this one: the quiz on the Model Context Protocol, the quiz on agents and workflows, and the final assessment. The course ends with that final assessment and a completion badge.